**Q: Writing our team's checklist for shipping Claude features. What should the line about effort say?**

Give it two items: set effort explicitly, and evaluate the chosen level on your own use cases before deploying. Effort controls how many tokens Claude spends on a response, and in the Messages API it is set with `output_config.effort`. An explicit value matters because the default differs from model to model, and the right starting point depends on both the model and the workload. Claude Sonnet 4.6 shows the gap: it defaults to `high`, while `medium` is the recommended level for most applications. Testing matters because the impact of each level varies by task type, so a level that worked for one feature tells you little about the next.